The Anthropic-provided tools on the Claude API each have a side, which says where execution happens. Client-side tools are executed by the developer's harness (the application code that handles Claude's tool calls), and server-side tools run on Anthropic infrastructure.

| Tool | Side |
| --- | --- |
| Bash | Client |
| Text editor | Client |
| Memory | Client |
| Code execution | Server |
| Web search / web fetch | Server |
| Computer use | Client or server |

Computer use is the only tool in this list that is available on both sides.